The `lead-triage` skill in Anthropic's Small Business plugin describes the connectors it names as "the tested paths, not a wall." If the owner wants the flow to use a tool that isn't connected or listed, Claude is told to offer `build-connector`. That option checks the connector directory first and otherwise connects through Zapier, never hand-building against a raw API. Once the connection exists, the tool joins the skill like any other optional connector, under the same approval gates.